Users of a spreadsheet copilot say that answers sometimes seem to forget earlier working, yet the developer's dashboard shows only successful calls. The copilot uses the Claude API with Claude Fable 5.2 and was configured to keep serving when history changes.

That configuration is `prefix_mismatch_behavior` set to `"drop_block"`, part of preserved thinking. The API checks replayed `thinking` blocks against the conversation that produced them, and under this value it drops the reasoning after an edit without failing the request. A success counter therefore misses the loss. The developer should log the `input_transformations` entries in responses, where entries such as `prefix_binding_mismatch` appear. Under the other value, `"error"`, the mismatch surfaces as a 400 error, and those 400s should be logged. Logging is needed whichever of the two settings the integration chooses.